**Q: I'm contributing a feature to anthropic-sdk-ruby and it needs to signal failures. What are the house rules for raising errors?**

The repository's CLAUDE.md sets three expectations for new code. First, reuse the SDK's existing error types, which derive from `Anthropic::Errors::Error`, instead of adding types or raising a bare `StandardError` or `RuntimeError` for SDK conditions. Second, when one exception leads to another, keep the original as `cause`. Third, don't map HTTP statuses to exception classes yourself. That mapping is left to `APIStatusError.for`, the factory that picks subclasses such as `NotFoundError` or `RateLimitError` by status.